**Anthropic Human Review under Enterprise Frontier Safeguards**

Anthropic Human Review has to be off for Enterprise Frontier Safeguards (EFS, in beta). With it off, your own team reviews the workspace's Safety Cases. The way it gets turned off depends on the interface. In the Claude Console, saving a workspace with a customer-owned bucket selected turns it off, and that can take up to 2 hours. In the Admin API, attaching the bucket leaves it unchanged, so the attach request also sets `inference_data_privacy.human_review` to type `disabled`:

```python
"human_review": {"type": "disabled"}
```